Restructuring at an online ticket marketplace means six engineers leave on Friday. The engineering manager's checklist has one line, "their Claude keys die with their accounts," and she wants to confirm it before removing them from the Claude Console organization.

The line is true for some keys only. On Claude Platform, the effect of removing a user depends on the key type:

- **Personal keys** stop working when their user is removed.
- **Service account keys**, which act as a non-human identity, keep working after their creator is removed. Archiving the service account stops them.
- **Workspace API keys** keep working.
- **Keys in the Claude Code workspace** are each bound to the member who created them and stop when that member is removed.

Her checklist needs a line for each type. The Admin API can read existing keys for the inventory and change the status of any surviving key she wants to retire.